`anthropic.BetaManagedAgentsSessionAsyncToolsEnabledParams` is the Go SDK's beta struct that marks async tools as enabled for a Claude Managed Agents session. It can be passed with no fields filled in. A pointer to it goes in the `OfEnabled` variant of `anthropic.BetaManagedAgentsSessionAsyncToolsParamsUnion`, and that union is the `AsyncTools` value in the call to `client.Beta.Sessions.New`.

```go
session, err := client.Beta.Sessions.New(ctx, anthropic.BetaSessionNewParams{
    Agent:         anthropic.BetaSessionNewParamsAgentUnion{OfString: anthropic.String(agent.ID)},
    EnvironmentID: environment.ID,
    AsyncTools: anthropic.BetaManagedAgentsSessionAsyncToolsParamsUnion{
        OfEnabled: &anthropic.BetaManagedAgentsSessionAsyncToolsEnabledParams{},
    },
})
```